`roles/claude.user` covers what an application typically does with Claude Models on Google Cloud (Anthropic managed): sending messages, counting tokens, and managing batches, files, skills and Claude Managed Agents resources. This gcloud CLI command grants it on the project `my-project-id` to a service account named `my-app`:

```bash
gcloud projects add-iam-policy-binding my-project-id \
  --member="serviceAccount:my-app@my-project-id.iam.gserviceaccount.com" \
  --role="roles/claude.user"
```